**Q: Before I add CREparser Lease Abstraction to Claude, I like to know what a connector exposes. Which of its tools have to do with getting lease files in and reading them?**

Going by their names, eight of the tools in the CREparser Lease Abstraction marketplace listing concern uploads, PDFs, reading, searching or deletion:

```
lease_prepare_upload
lease_open_upload
lease_combine_pdfs
lease_read_pdf
lease_read_pages
lease_search_text
lease_refresh_pdf_access
lease_delete
```

Two of them carry "upload" in the name, `lease_prepare_upload` and `lease_open_upload`. Three mention PDFs: `lease_combine_pdfs`, `lease_read_pdf` and `lease_refresh_pdf_access`. The remaining three are `lease_read_pages`, `lease_search_text` and `lease_delete`. All eight share the `lease_` prefix. The listing presents these tools by name only, without individual descriptions or parameters.